A data analyst named Sofia joins a hotel chain and finds that Claude Code on her account has none of the company settings her onboarding notes describe. She has not been added to any team yet, and the administrator, Ben, assumed she would fall back to the company-wide settings.

That fallback does not happen once Claude Code managed settings are in `rbac_groups` mode, which applies settings by RBAC Group. After the switch, a member in no listed RBAC Group receives the default settings, or no settings at all if no default is set. The organization settings are not used for her. To give members like Sofia a baseline, Ben needs default settings in place.

The mode is changed through `POST /v1/organizations/claude_code/managed_settings/configuration`, part of the Claude Code Managed Settings API, which is in beta and available to Claude Enterprise organizations only.